An operations coordinator maintains a spreadsheet of the add-ons her company uses with Claude, with a count of what each one offers. A colleague has asked for a documentation add-on, and she needs its full inventory before filling in the row.

The Claude marketplace listing for Promptless shows 19 tools. Six refer to documentation files and collections, such as `read_documentation_file` and `list_doc_collections`. Six refer to tasks, such as `submit_documentation_task` and `get_task_status`. Four refer to suggestions, such as `get_suggestion_diff`, and `request_changes` is one more. That accounts for 17. The remaining two are `connect_integration` and `get_account_status`, whose names point to integrations and the account instead of pages, suggestions or tasks. She records 19 for Promptless, whose tagline is "Search, read, and edit your documentation".